**Q: Can a DMCA notice that gets most of the required parts right still be defective?**

Yes, according to the takedown skill (`/ip-legal:takedown`) in the ip-legal plugin of Anthropic's anthropics/claude-for-legal repository. The skill describes the two relevant provisions as element-by-element statutes: every required element must be present or the notice is defective. This applies to §512(c)(3), which governs the takedown notices drafted in `--send` mode, and to §512(g)(3), which governs the counter-notices drafted in `--counter` mode. On that description, one missing required element is enough to make either kind of notice defective. Defects are also among the things that the skill's `--respond` mode assesses when it triages a notice you received.